One Claude Messages API conversation can hold both readable and encrypted advice, for instance when early turns consult `claude-opus-4-8` and later turns consult `claude-opus-5-6` through the beta advisor tool. Code for such a conversation needs to process `advisor_result` as well as `advisor_redacted_result` content. Where thinking blocks are present, additional caution applies, because changing the advisor model mid-conversation counts as modifying `tools`.